The `vimInsertModeRemaps` object in Claude Code settings, which remaps INSERT-mode key sequences in vim editor mode, accepts one kind of entry. Each key must be exactly two printable characters typed one after the other, and each value must be `"<Esc>"`, the only supported target. Claude Code ignores any entry that doesn't follow these rules. A valid object looks like this:

```json
{
  "vimInsertModeRemaps": {
    "jj": "<Esc>"
  }
}
```